**What decides whether the fallback model thinks before picking up a refused answer?**

*I assumed that with `thinking` matching on both Claude requests, the continuation always thinks.*

A matching `thinking` field doesn't settle it. What counts is how the refused partial output ended. In the fallback credit beta, a retry can send that partial output back so a fallback model continues the response. Thinking stays on for the continued response in exactly one situation: the partial output ended with a server tool result or an MCP tool result.

Any other ending, such as a paragraph cut off mid-sentence, makes the fallback model resume the text directly. If your interface shows a thinking panel, don't rely on it filling during a continuation unless the refusal came right after such a tool result.